**Claude-issued assertions: lookup by `email`**

A Claude-issued identity assertion in Enterprise Managed Auth (Claude Team and Enterprise plans) is matched to a user by `email`, since its `sub` is opaque and optional to store. The connector's authorization server compares the whole address, ignores letter case, and keeps dots and plus tags.

Signing in by `email` is safe only when the service has verified that user's address, or the address is on a domain the workspace (customer tenant) has verified. Issuer URLs aren't secret, and whoever runs an identity provider can put any address in `email`, so someone could register another customer's issuer URL, or their own provider, in a workspace they control.